Two conversations can receive the same edited tool definition during a move to Claude Opus 5.6 and end differently. One that began on Claude Sonnet 5 or on Claude Opus 4.1, 4.5, 4.6, 4.7, 4.8, or 5 can't fail because of the edit unless it already contains blocks from a model with preserved thinking, such as Claude Opus 5.6. One that began on Claude Sonnet 5.5, Claude Sonnet 5.6, or Claude Opus 5.5 has its older thinking blocks verified as well. The difference lies in the reach of the prefix check.